Sign in with Claude carries a beta warning on Claude Platform. As a Beta Service it is prerelease software: endpoints, parameters and behavior can change while the beta lasts, and it might not be suitable for production use. Anthropic provides it under your agreement with Anthropic, such as the Commercial Terms of Service (https://www.anthropic.com/legal/commercial-terms), and under the Service Specific Terms (https://www.anthropic.com/legal/service-specific-terms).